Live text on screen and a complete message afterward can come from a single Claude API request in Rust. Consider a writing assistant that displays a draft while it is generated and then records how many tokens the draft took. With the beta Anthropic Rust SDK, it opens an accumulating stream, loops over events to print each text fragment, and ends by awaiting `final_message()`, whose `usage.output_tokens` holds the count:

```rust
let mut stream = client.messages().create_stream(params).accumulate().await?;
while let Some(event) = stream.try_next().await? {
    if let Some(text) = event.text_delta() {
        print!("{text}");
    }
}
let message = stream.final_message().await?;
let used = message.usage.output_tokens;
```